**Q: Claude Tag spend caps: where? Not seeing them in the admin settings.**

They are on a separate page. Claude Tag spend limits live on the usage page at `claude.ai/admin-settings/usage/claude-tag`, not on the main admin page at `claude.ai/admin-settings/claude-tag`. An admin changes them.

The usage page holds the organization-wide spend limit, the default limit for channels, and per-channel limits, and it shows each channel's spend against its limit. Two caveats apply. If your organization bills through a reseller, the usage page is not available. Usage covered by a promotional credit isn't counted there and shows as $0.00.